A validity of 3650 days, an RSA 2048 key, and extensions for basic constraints, key usage and subject key identifier describe the certificate authority (CA) that a developer builds for local testing of MCP tunnels, a research preview on Claude Platform. In Windows PowerShell the quickstart builds it this way:

```powershell
openssl req -x509 -newkey rsa:2048 -nodes `
  -keyout data/ca.key -out data/ca.crt `
  -days 3650 -subj "/CN=mcp-tunnel-ca" `
  -addext "basicConstraints=critical,CA:TRUE" `
  -addext "keyUsage=critical,keyCertSign,cRLSign" `
  -addext "subjectKeyIdentifier=hash"
```

The result is a CA that goes on to sign the proxy's server certificate, and its common name is `mcp-tunnel-ca`.